A hiring coordinator at a large field-staffing operation watches people accept a job and then wait days before working a single shift. She wants to know how another employer of frontline workers is tackling that wait. Advantage Solutions, whose 60,000 frontline teammates demo products and restock shelves across North America, has a workforce operations push aimed at this measure, which it calls time to first shift for new hires. Its approach centers on communication. Advantage is using Claude Code, working alongside Tenex, an AI transformation firm, to redesign the communication channels it uses with new hires and to compress the timeline between acceptance and the first shift. Tenex is the same firm that ran Advantage's enterprise AI diagnostic in early 2026. The effort sits alongside Advantage's event manager compliance tool as part of its workforce operations work with Claude.